There is no such thing as an unversioned call to the Claude API. Creating a message and downloading a file are both requests, and every request uses an API version. For a developer working in C#, the practical question is where that version comes from. The answer lies in the project's dependency: the API version that was current when the installed major version was released. The dependency in question is the Anthropic C# SDK, the `Anthropic` NuGet package.